When a product needs a model outside the Fable family for customers covered by Enterprise Frontier Safeguards (EFS), two platforms drop out. EFS, in beta on the Messages API, puts safety data in a bucket that the company or the customer holds. Claude Models on Google Cloud (Google managed) and Amazon Bedrock (bedrock-runtime) list only Claude Fable 5, 5.1 and 5.2. Three platforms remain: Claude Platform on AWS with "All models", plus the Claude API and Claude Models on Google Cloud (Anthropic managed), which name particular versions of Claude Opus, Claude Sonnet and Claude Haiku.